A terminal line in Claude Code like `Received 87 bytes`, giving a size and nothing else, indicates that a subagent fetched the page rather than Claude calling WebFetch directly. So does a permission prompt titled `Fetch · from the web-fetch agent`. Other surfaces have their own markers: the Desktop app and claude.ai/code display a row that opens a subagent pane, and VS Code displays an **Agent** row. All of them point to the built-in `web-fetch` subagent.